The team behind a warehouse inventory tool has uploaded a stock report with `client.beta.files.upload` and holds the returned `file` object. Now they want their agent to open the report at a path they choose, and they are unsure where to connect the two.

In Claude Managed Agents, the link is made when the session, a single run of an agent in an environment, is created. With the TypeScript SDK's beta namespace, `client.beta.sessions.create` accepts a `resources` array. A file entry has `type: "file"`, the uploaded file's ID in `file_id`, and a `mount_path` that says where the file is mounted.

```typescript
const session = await client.beta.sessions.create({
  agent: { type: "agent", id: agent.id, version: agent.version },
  environment_id: environment.id,
  async_tools: { type: "enabled" },
  resources: [{ type: "file", file_id: file.id, mount_path: "/data.csv" }],
});
```

Here `agent` and `environment` were created earlier, and the stock report is mounted at `/data.csv`.